**I run `claude -p` in a script and it kicks off subagents in the background. How long does it hang around for them once the last turn is done, and can I change that?**

By default, Claude Code idles for up to 10 minutes (`600000` milliseconds) after the final turn of a non-interactive `-p` run while background work such as subagents and workflows is pending. The environment variable `CLAUDE_CODE_PRINT_BG_WAIT_CEILING_MS` changes that ceiling, in milliseconds, and a value of `0` waits indefinitely. It needs Claude Code v2.1.182 or later.

```bash
export CLAUDE_CODE_PRINT_BG_WAIT_CEILING_MS="1200000"
```

That example raises the ceiling to 20 minutes. The ceiling measures idle waiting and not total run time: the clock starts over every time Claude takes a turn to handle a background result.